Self-hosted Managed Agents under Legacy ZDR is the sole exception in the zero data retention (ZDR) status of Claude Managed Agents, which is in beta. Outside that case, the status is "Not eligible". Managed Agents sessions are stateful resources, and a session's transcript persists until you delete it. The endpoints to which this data handling status applies are `/v1/agents`, `/v1/sessions` and `/v1/environments`.